`/design-sync` and `/import` are Claude Code commands that are unavailable on cloud providers. They are also unavailable through a Claude apps gateway. The restriction on `/import` extends to its subcommand form, `claude import`. Commands as a feature work on every Claude Code provider, and these two are among the provider-specific exceptions.